You don't have to work out which changes went through, or trim the request, when an Enterprise Frontier Safeguards (beta) workspace call to the Admin API ends halfway. Already saved changes are not applied a second time, so the same request can go out again after you have read the message and done what it says. This holds for a response reporting that some changes might have been saved and others not. Create requests that answer with `workspace_created_incomplete` fall outside it, since repeating one makes a second workspace.